To export CSV data from OneSignal's customer engagement platform, an AI agent has two tools: `export_audience_activity_csv` for audience activity and `export_subscriptions_csv` for subscriptions. A separate pair deals with custom events, namely `create_custom_events` and `get_custom_events`. These four tools are part of the OneSignal MCP server, which the Claude marketplace on claude.com lists as a connector built on the Model Context Protocol (MCP).